**What does "is bound to a different conversation" mean? I'm sure it's the same chat.**

That text comes from the Claude API's 400 error for a thinking block that failed the prefix check, which the API reference calls the conversation check. Both names refer to one mechanism.

Models with preserved thinking, such as Claude Opus 5.6 and Claude Sonnet 5.6, store a fingerprint of each thinking block's prefix in the block's `signature`. The prefix is `system`, `tools`, and every earlier message. If what precedes the block in your request differs from that record, the error says the block `is bound to a different conversation`. The check looks at content, so an edit within the same chat can trigger it.